**Q: Is there a key for jumping between the canvas and the panels in the Claude Design editor?**

Use F6 to send keyboard focus to the next area and Shift+F6 to go back to the previous one. Cmd+F6 on a Mac, or Ctrl+F6 on Windows, works in place of F6, with or without Shift.

The areas are the top bar, the canvas, and the properties panel. If something is selected while the properties panel is closed, F6 makes one more stop at the toolbar floating over that selection.

Watch out when you're typing in a text layer. F6 takes you out of the text edit but doesn't end it, so press Escape or Tab to finish the edit first.